**Two storage errors, similar names: what separates `storage_bucket_required` from `storage_not_approved`?**

They point at different parts of an Enterprise Frontier Safeguards (EFS, in beta) setup on Claude Models on Google Cloud (Google managed).

`storage_bucket_required` concerns the project. Check that the bucket for the region you called is active, and that you turned on EFS for the project.

`storage_not_approved` concerns the end customer. Check that the request names an active user profile, the record with a `uprof_` ID that you send for each customer. Timing can also be behind it: a newly created profile can take a minute or more to reach Google Cloud, so a request sent right after onboarding may be too early.